A freelance consultant named Tomasz has agreed to build an application for a wholesale client whose staff work in SAP. The client's design brief specifies which page layouts the application must use. Before he adds a new tool to his setup, Tomasz wants to confirm that it handles the layouts in the brief.

He checks the SAP Fiori MCP Server, a connector in the Claude marketplace that generates and adapts SAP Fiori elements applications with AI coding assistants. Its listing names three supported layouts:

- List Report
- Object Page
- Flexible Column

The exact wording is "Supports List Report, Object Page, and Flexible Column layouts." Tomasz compares the brief against those three names. His client asked for a List Report and an Object Page, and both appear among the supported layouts, so he selects "Add to Claude" on the listing.